**Fallback list: how a failing entry is treated on a stream**

The fallback list is the ordered set of entries that the Claude SDKs' client-side refusal fallback middleware (beta) tries after a refusal. On a streaming request, an entry whose request fails is skipped. The credit token, which the refusal can carry under the `fallback-credit-2026-07-01` beta, then goes to the entry that follows. Once all entries have failed, the middleware gives your code the refusal. Non-streaming requests have separate error rules that vary by SDK.